**Q: Am I right that PostToolUse in Claude Code gets to see what the tool produced?**

You are. PostToolUse is a Claude Code hook, an automatically run command, that fires immediately after a tool completes successfully. Your script receives information about what happened, including the tool output, and matchers filter which tools trigger it. Anthropic's December 11, 2025 hooks article suggests using PostToolUse to run Prettier, Black or gofmt after every file write to enforce formatting. Its other suggestions are logging all file modifications to an audit trail, triggering linters and showing warnings after code changes, and sending notifications when certain operations complete.